"How to prepare for AI-driven code modernization projects," Anthropic's guide of September 23, 2026, divides the process into six steps. First, define the target, meaning the tech stack and behavior required. Second, create the certificate, the conditions a change must meet to count as correct. Third, set the promotion policy, the path to production. Fourth, put the prerequisites in place: environment, CI/CD, review capacity and approvals. Fifth, build and refine the agentic workflow in Claude Code. Sixth, run the modernization by proving the workflow end to end on a small partition of the codebase and then scaling.